**Q: A platform client in anthropic-sdk-python leaves a constructor argument out of `copy()`, but `__init__` only uses it to work out `base_url`. My sense is that's not a finding. Correct?**

Correct. The repository's own rules in REVIEW.md say not to report a platform client constructor argument left out of `copy()` when `__init__` only uses it to derive another argument, such as `base_url`. The exemption depends on that condition, so confirm that `__init__` uses the argument for nothing else.

Two docstring patterns are on the same "Don't report" list: an `Args:` block in an `__init__` docstring that repeats the async twin's `__init__`, and `from anthropic` appearing in a docstring's example code.